**Q: When Anthropic announced general availability of computer use, the Skills API, and the Files API, were all the tools offered on Microsoft Foundry and Vertex AI as well? That's what I'd assumed.**

No, availability differed by platform. At the time of the announcement, all four were available on the Claude Platform: the computer use tool, the browser use tool, the Skills API, and the Files API.

Through Microsoft Foundry, Anthropic listed two as also available: the Skills API and the Files API. For Google Cloud's Vertex AI, Anthropic said the updated computer use tool and the browser use tool were coming soon, so they were described as upcoming there and not yet as available.